A user with no configured consents repository who has also supplied no sample consent will not get a draft straight away. In that situation Claude is instructed to halt: it should not begin the Step 1 intake questions, draft from a generic template, or "get started" with a filler format. Either a repository or a seed consent avoids the halt, where a seed is a prior consent uploaded that session or one referenced under Consent format with its resolution, recital and authorisation language extracted. Anthropic's claude-for-legal written-consent skill calls this rule its no-precedent hard stop.